**I assumed I have to archive the agent after every run and bring it back next time. Is that how Claude Managed Agents works?**

It isn't. Agents in Claude Managed Agents are reusable across runs, so archiving an agent is optional. Archiving is also permanent, which means it is not a way to park an agent between runs. If you expect to use the agent again, leave it as it is. The Claude Cookbook's MongoDB Atlas fraud-review example takes this approach: its Python cleanup archives the session and the environment and does not archive the agent.

```python
client.beta.sessions.archive(session.id)
client.beta.environments.archive(environment.id)
# Agents are reusable across runs; archiving is optional and permanent.
```